**Five mistaken beliefs about federating Microsoft Entra ID with the Claude API**

With Workload Identity Federation, an Azure workload trades an Entra-issued JWT for a short-lived Anthropic access token. Anthropic keeps an issuer record for the Entra tenant and a federation rule that checks the token's claims. Each belief below sounds plausible and is wrong.

*"Matching `audience` and `tid` identifies my service."* Those two values fit every caller in the tenant, because any identity there may request a token for the registered audience. Without a match on `oid` (or on `azp`/`appid`), the rule admits all of the tenant's managed identities and service principals.

*"`subject_prefix` is always an exact comparison."* The field matches the token's subject and can accompany the `claims` map or replace it. A full 36-character object ID selects one Entra identity only because Entra's `sub` values for these identities are canonical GUIDs of fixed length. That guarantee comes from Entra's subject format and does not carry over to `subject_prefix` in general.

*"`claims.tid` does nothing, since the issuer URL names the tenant."* The URL does restrict tokens to one tenant. The extra claim is defense in depth against configuration drift, for the case where someone edits the issuer record later.

*"Discovery mode needs v2.0 tokens."* The v1.0 issuer `https://sts.windows.net/<TENANT_ID>/` and the v2.0 issuer `https://login.microsoftonline.com/<TENANT_ID>/v2.0` share one JWKS (the set of signing keys). An issuer with `"jwks": { "type": "discovery" }` therefore works for either version.

*"A different token version means rewriting every claim match."* The `oid`, `sub` and `tid` claims hold the same values in v1.0 and v2.0 tokens, so matches on them need no change.